Silence in a streamed Claude API response does not have to be filled by model output. The application can supply its own signal that work is in progress. On a screen, it can tell the user which tool is in use at the moment; in a voice product, it can say a few words as a tool call begins. These techniques are the status line and the short spoken holding phrase, and they change how long the wait feels more than how long it is.